The certificate, in Anthropic's guide "How to prepare for AI-driven code modernization projects," is the set of conditions or tests that every modernization change must meet. The guide advises picking the conditions that give the strongest cumulative evidence that a change is correct against the target, the end state of the modernization. Each condition should be checkable without a human in the loop. That lets the agentic workflow, a custom Claude Code dynamic workflow that produces the changes, iterate on a change until it meets the certificate or flag it for human review if it cannot.